**Tier 6 in the `custom-connector` skill**

Tier 6 is screen automation, the last-resort rung on the seven-tier access ladder of the `custom-connector` skill in Anthropic's Claude for Manufacturing plugin. The skill recommends against it by default, a stance it describes as stronger than mere discouragement. Nothing is built at Tier 6 until the customer has given explicit, informed acceptance of its fragility.